A school librarian wants to learn how to use an AI assistant for her work, but she has no training budget and doesn't know where to start. She also wonders whether one place covers both everyday use and the more technical products her nephew, a programmer, keeps mentioning.

Claude Academy is the place to look. It is Anthropic's learning site for Claude, it is free, and it lives at academy.claude.com. The site holds four kinds of material: courses, lessons, tutorials, and use cases. That material covers Claude itself, Claude Cowork, Claude Code, the Claude Developer Platform, and more. The librarian can begin with the material on Claude, while her nephew can go to the Claude Code or Claude Developer Platform content on the same site. Neither of them pays to use Claude Academy.